Keeping tasks organized while collaborating with Claude is a need that Claude Cowork meets with projects. A user who has built up a number of tasks in Cowork, the product for shared workspaces and long-running work with Claude, can turn to projects to put them in order. The Claude Help Center covers this use in an article of its own.